**Review of a rollout plan for Claude-issued auth**

An admin on Claude's Team plan drafted this plan for Claude-issued auth, the beta option within Enterprise-managed auth (Team and Enterprise) where Claude signs members into connectors without an identity provider.

> 1. Enable Claude-issued auth for HubSpot, Figma and Slack.
> 2. I'm a Claude admin, so no one else is needed.
> 3. Email addresses can be sorted out afterwards.
> 4. When someone leaves, remove them from Claude and recycle their address.

**Item 1.** HubSpot and Figma are fine, but Slack is not in the beta. Claude-issued auth works only with connectors whose provider supports it, and the beta includes Amplitude, Apollo.io, Atlassian, Datadog, Dropbox, Figma, Granola, HubSpot, Linear, Mixpanel, Notion, PagerDuty, Semrush and Supabase.

**Item 2.** Setup needs an admin of each connected service who can add a trusted issuer to the workspace. The author may hold that role in HubSpot and Figma, but should confirm it. Each provider's setup guide should be read too, since some providers have requirements of their own, such as SSO on their side.

**Item 3.** Matching emails is a prerequisite. Users are matched by email, so each person's Claude email must equal the email on their account in the service.

**Item 4.** Removal from the Claude organization stops Claude from signing the person in, yet access already granted at a service lasts until it expires. Add a step that removes them from each connected service before the address is reused. Otherwise a new person with that address could be signed in to the old account.